**Internal packages flagged as unresolved imports**

In a monorepo, the language server behind a Claude Code code intelligence plugin may mark imports of your internal packages as unresolved when they are actually fine. This can happen if the server hasn't been configured for the workspace. The reports don't block Claude from editing, and there is no Claude Code fix to apply. They are false positive diagnostics.